**Q: I set `max_wait_seconds` to 600 and Claude sent `timeout_seconds: 120`. Which applies? And does hitting the limit kill the stuck job?**

Use 120. For async tools on the Claude Messages API, the limit on holding a `wait` call (leaving it unanswered) is the smaller of `timeout_seconds` from Claude's call and `max_wait_seconds` from the wait tool's entry in `tools`. Your application enforces it. If neither is set, no limit exists, so consider adding one yourself.

Reaching the limit doesn't end the running call. It covers one wait only, and Claude can call `wait` again afterward. To give up on a call that never finishes, you have to end that call.

```json
{ "type": "wait_20261101", "name": "wait", "max_wait_seconds": 600 }
```